A screenwriting assistant builds its list of backup models by merging settings from several config files. After a merge, requests to the Claude API begin failing with one of two 400 `invalid_request_error` messages:

```text
fallbacks: List should have at most 3 items after validation, not {count}
```

```text
`fallbacks[{index}].model` '{entry}' duplicates an earlier entry in the fallback chain.
```

Both come from limits in server-side fallback, the beta (header `server-side-fallback-2026-07-01`) that retries a refused request on another model. The `fallbacks` list can hold three entries at most, so a longer one must be cut to three or fewer. Entries must also be distinct: when two resolve to the same model, one has to be removed. The merge code should check both rules before sending.